An agent definition can often name a model that postdates your self-hosted Claude Managed Agents server's release with no edit to the settings file. This works when the server discovers the model in the model list that the provider serves. If discovery fails, you learn of it when you save the agent, through the error `model is not supported`. The providers that behave this way are the Claude API and Amazon Bedrock, selected by setting `inference.provider` to `anthropic` or `bedrock`.